**Q: Hebbia just switches to each new model when it ships, right? No real vetting?**

No. Hebbia, which makes diligence software for finance, puts every new model through its own finance-specific benchmark, head to head against the model it would replace. The benchmark is hard on purpose, and what it measures is expanded with each release so that it keeps pace as models improve. Keeping answers accurate at scale is the job of Hebbia's applied AI research team, which Adithya Ramanathan leads. He frames the goal as finding signals: getting a model to draw on the right data, in the right context, and surface what a customer wants to know. This process was described in a July 13, 2026 claude.com article.